**Terraform finished cleanly in eu-west-1, yet "Test setup" fails for our EFS bucket. How can both be true?**

Two separate checks look at the region in the Enterprise Frontier Safeguards (EFS) Amazon S3 setup. Terraform's check stops the apply when `AWS_REGION` or your AWS profile disagrees with the `region` variable, or when the region sits outside the standard `aws` partition (GovCloud (US), China or another separate part of AWS). If you set both to eu-west-1, that check passes.

"Test setup" then compares the bucket with the region entered in the Claude Console, and a bucket anywhere else fails. Compare your region with the one in the Console's command. Anyone without a command from the Console should use us-east-1, which Anthropic recommends.